**Briefing: deployment and security in agentic coding tools**

*Subject.* This briefing summarizes what Anthropic's Code Modernization Playbook says about where an agentic coding tool should run and how it should be secured when an enterprise uses it to modernize legacy code.

*Where the tool runs.* Enterprise development teams, the playbook states, require flexibility in deployment. A tool must operate effectively in terminals, integrate with IDEs (integrated development environments), or run as a headless CLI (command-line interface) tool for automation scenarios. The playbook adds that cloud-based and local deployment options let all organizations benefit from AI assistance, whatever their security posture or infrastructure constraints.

*The path that code takes.* Under the heading "Secure by design," the playbook describes enterprise-grade security as code and queries going directly to AI models over encrypted APIs. They do not pass through intermediary servers on the way.

*Control over edits.* Secure tools, as the playbook describes them, demonstrate their work transparently. They show the changes they plan to make and request approval before modifying code.

*Governance.* Two mechanisms are credited in the playbook with maintaining governance and compliance requirements: comprehensive audit trails and role-based access controls.

*Cloud platforms.* The playbook names Amazon Bedrock and Google Vertex AI among the secure cloud enterprise AI deployments that a tool can integrate with. It says this integration provides flexibility while maintaining security standards.